After a weekend of weaving, a basket maker has one good picture of a new market basket and knows its size and material. He asks whether that is enough to get a whole shop entry written, and whether he gets a say before anything is saved.

The `listing-from-photo` skill, one of seven in the Create Listing for Etsy plugin in the Claude marketplace, covers both points. It creates a complete Etsy listing from a product photo or a few facts, so either can serve as the starting material. The listing includes a title, 13 tags, a description and a category. The skill saves the listing as a draft after approval. The basket maker therefore approves it first, and what gets saved at that point is a draft.